# Worked Example: Updating Readers and Checking Results in Flipsnack from Claude

Flipsnack is a platform where digital flipbooks, among them reports, brochures, magazines and catalogs, are created, published and shared. This example follows an admin of a paid Flipsnack workspace who manages a report and a magazine through the Flipsnack connector for Claude.

**Signing in.** She signs in with her Flipsnack account through OAuth. The connector calls Flipsnack's own API, and each call is confined to the account she signed in with.

**Checking the report's readers.** The report is a private collection, so it has a list of allowed readers. She asks Claude to show it. The people who should read the report have changed, so she gives Claude a new list to replace the old one. Replacing reader permissions is marked as destructive, and Claude asks her before it runs the change.

**Sending the magazine.** The magazine is a published collection, which the connector can share by email. The message goes out with her workspace's brand settings.

**Looking at the numbers.** Later she asks how the magazine is doing. The connector reads that collection's impressions, views, time spent and downloads. She narrows them with the optional date range and requests the per-page breakdown. For the report, she asks about one reader, since analytics are also available for a single reader of a collection. Her last request is for totals covering the whole account.